Having Claude fix reported issues takes a single key in Claude Code 2.1.105: the user presses `f` in `/doctor`, whose layout was also improved with status icons in that version. The release added a second name for an existing command too. Anyone wanting `/loop` can reach it by typing its alias, `/proactive`.